**Policy files as protected files in Claude Approvals**

A Claude Approvals policy file, which sets who has to approve GitHub pull requests, is a protected file. A pull request that changes it can need a person with write access. That requirement has two limits. The person can be the pull request's own author, and a machine user, meaning a user account that a script or an agent drives, counts as a person.